A film festival's scheduling agent has been working for hours on screening slots when the developer runs an end-of-season script that retires last year's venue notes. The running Claude Managed Agents session had those notes attached. It carries on, yet what it learns about a projector change never gets saved there.

The notes are a memory store (public beta), a set of text documents mounted into a session's container, and the script archived it. Archiving leaves existing session attachments in place, which is why the session kept its link to the store. The archived store, however, rejects all new memory writes, including those from sessions attached beforehand.

Because there is no unarchive, writes cannot be restored on that store, and new sessions cannot attach it. The script should archive a store only once no running session still needs to write to it.